**Q: I'm writing a parser for the result of detaching a service account from a workspace. What does a successful response contain?**

A successful call to the Claude API's beta Remove Workspace From Service Account endpoint (`DELETE /v1/organizations/service_accounts/{service_account_id}/workspaces/{workspace_id}`) returns three fields. `type` is `"service_account_workspace_member_deleted"`. `service_account_id` is the tagged service account ID (`svac_...`) named in the request, and `workspace_id` is the tagged workspace ID (`wrkspc_...`) named in the request. With placeholder values, the 200 body is:

```json
{
  "service_account_id": "service_account_id",
  "type": "service_account_workspace_member_deleted",
  "workspace_id": "workspace_id"
}
```

Don't read a 200 as proof of a change. It is also returned when the membership was already removed, and when the target is the implicit default-workspace membership, which persists.